A first-time Kubernetes install of the self-hosted Claude Managed Agents server declares that it is new, names an environment, and gives a database address. In `cma-server-values.yaml`, those become `earlierNames: false`, an `environments` item with `name: default` and `namespace: cma`, and `database.url`. Where the database stores passwords as SCRAM, the string ends with `require_auth=scram-sha-256`. Where it doesn't, that part is left out:

```yaml
database:
  url: host=10.20.0.5 port=5432 user=cma_server dbname=cma_server sslmode=require
```